**Who decides where the money goes?**

The recipient of a refund should be determined by data you already hold. If the agent passes the payee along with the request, the agent is the one supplying that value. Accepting just the refund's ID and looking up the payee yourself keeps the value tied to your records. The same design applies to any custom tool that takes a risky step in Claude Managed Agents (beta) when async tools are in use, meaning that the agent calls its tools from scripts: the step's values come from your records.